**Worked example: reading a Claude Tag ownership message**

An ownership message is the post that hands Claude an ongoing job in a Claude Tag channel. It states the goal, what Claude owns, and which decisions return to the person. Here is one for a launch, taken in three parts.

> "The goal: we launch on October 14 with no open blockers."

The opening sets the channel's north star, meaning one measurable outcome that a person chooses. A goal like this lets Claude propose work. It is no longer limited to responding when something is stuck.

> "You own keeping us unblocked until then. Read the tracker and these channels. When something is stuck, find out whether we need information or a decision. Get the information yourself."

These sentences name Claude's responsibility and what it should read. They also split stuck items into two kinds and leave the information gathering to Claude.

> "Bring me anything about scope, timeline, or a real trade-off, grouped twice a week."

The last sentence marks what Claude escalates. Grouping matters because the person's attention is the limit once Claude runs ongoing work. For the same reason, ask Claude to bring each decision with what it recommends.

Make the first check after a few days. The handover counts as done when three things are true: the ownership message is posted in the channel, Claude has acted on it once without being asked, and Claude has brought you one decision instead of making it.